A finance-minded lawyer auditing vendor agreements wants four things from each: when it expires, how long the notice period runs, the amount of any cap, and a percentage figure. Each should come back in a consistent form.

In the `tabular-review` skill of the `corporate-legal` plugin, from Anthropic's `anthropics/claude-for-legal` repository, four column types cover these values. A `date` column returns an ISO date and suits effective dates, expirations and termination notice deadlines. A `duration` column returns a number with a unit, for term length, notice period or survival period. A `currency` column returns a number with a currency code, for caps, thresholds, fees and purchase price references. A `number` column returns a bare number, for counts, percentages and page references. His four columns would be typed `date`, `duration`, `currency` and `number`, in that order.